An auto repair shop owner in Memphis learns best in a room with other people, and he can spare half a day but has no training budget. The Claude SMB Tour fits those limits. Alongside its fall release of Claude for Small Business, a set of connectors and ready-to-run workflows for owners, Anthropic announced that the tour was returning with its partner Tenex. The format is a free half-day workshop, and the announced cities were Boston, Pittsburgh, Detroit, Minneapolis, Phoenix, Memphis, Savannah, Bentonville, Tampa, and Raleigh. Memphis is on that list of ten, so the shop owner could register for a workshop in his own city. This was the tour's second leg, following a spring tour on which more than 1,000 owners in 10 cities took part.